Keeping a script's source code out of the context window while still getting its result is possible in an Agent Skill on Claude Platform. An instruction file points to the bundled script, and Claude runs it with no need to load the code. For example:

```bash
python scripts/analyze_form.py input.pdf > fields.json
```

This command extracts the form fields from a PDF. Of the two ways to use a bundled script, running it or reading it as reference, execution is the better choice for most utility scripts because of its reliability and efficiency.